A developer who wants to confirm that Claude Code signed in to the company's Enterprise Admin Console organization, and not to some other account, reads the terminal output right after `claude auth login` finishes. Picking the wrong account produces "Login successful.", which is the cue to repeat the command. The output that confirms the organization sign-in is "Signed in to the organization".